The approval flow of Claude Platform OAuth (beta) has a server step and a browser step. First, your back end sends every authorization parameter, along with its client credentials, in a `POST` to `https://auth.claude.com/v1/oauth/par`, the pushed authorization request (PAR) endpoint. A successful call comes back as HTTP 201, and the response holds `request_uri` and `expires_in`. Second, you direct the person's browser to the approval page at `https://auth.claude.com/oauth/authorize`. That browser visit carries `client_id` and the returned `request_uri`, and no other parameter.